**What does accessfy-audit cover? PDF forms too?**

PDF forms are covered. In the Accessfy Accessibility Checker – WCAG 2.2 plugin from the Claude marketplace, `accessfy-audit` uses the Accessfy tools to look for accessibility problems under WCAG 2.2, the Web Content Accessibility Guidelines. The inputs it handles are web pages, HTML, Word and PDF documents, and PDF forms. Its listing gives it several further jobs once problems turn up: it can get proof for a finding (an individual problem that Accessfy has flagged), simulate a screen reader, save reports, and fix the problems.